A real picture of where students stand, one that shifts from class to class, is what Jeff Rubin wants professors at Syracuse University to have. In the model he told Anthropic he is trying to build, that picture comes from learning analytics fed by a case study challenge. The professor issues the challenge after a lecture, drawing on its material, and students respond. The tool that judges each responding student's position and returns tailored feedback is Claude.